Clicking a link in the browser to install Claude Code's VS Code extension and seeing no editor open leaves two ways forward. One is to grant permission when the browser asks whether it may open the editor. The other skips the browser: with the editor in front of you, use `Ctrl+Shift+X` (Windows/Linux) or `Cmd+Shift+X` (Mac) and type the extension's name, "Claude Code", into the search.